For months, the `anthropic` package in a bus-timetable assistant has been pinned to a release before 1.0. The previous maintainer left a comment saying the networking code would need changes, without saying which. The new maintainer wants to lift the pin but has no checklist.

The change behind that comment is that the Anthropic Python SDK has been built on `httpx2` instead of `httpx` since version 1.0, and objects from the `httpx` package are rejected or fail at request time. Two aids cover existing `httpx`-era code.

One is a command:

```
/claude-api upgrade python
```

The other is the v1 migration guide, kept in the anthropics/anthropic-sdk-python repository on GitHub at `https://github.com/anthropics/anthropic-sdk-python/blob/main/MIGRATION.md`.

Either one gives the maintainer a path for moving the assistant's Claude API code to version 1.0 or later.